From within Claude Code, a developer can investigate where an application sits waiting on responses from the Claude API, and try out changes that reduce the delay while output quality does not drop. The tool for this comes from the Claude API skill, and it is started by running this command in Claude Code:

```
/claude-api latency-optimize
```